**Running `openssl verify` against `ca.crt` and a route hostname**

`openssl verify` produces the trust result when you check your own server certificate for a Claude Enterprise MCP tunnel. Use OpenSSL 3, work where you keep `ca.crt` and `tls.crt`, and replace `docs.abc123.tunnel.anthropic.com` with the hostname of one of your routes:

```bash
openssl verify -CAfile ca.crt -no-CApath -no-CAstore -x509_strict -purpose sslserver \
  -auth_level 2 -verify_hostname docs.abc123.tunnel.anthropic.com tls.crt
```

Trust passes when the output is `tls.crt: OK`. The command reads only local files, so it doesn't show whether the certificate authority is active on the tunnel.